An onboarding guide at a planetarium-ticket app describes what members may do with security sign-offs, and the draft lists only "can record them." The author has also noticed a small bin symbol on some entries and a menu on others.

The draft needs a second line. On the Security posture page in claude.ai, a member who can attest can also clear an attestation. In the control's details, **Clear attestation** sits in the actions menu at the end of the attestation's line. Some attestations show a button with a trash icon in place of that menu, for example one that has ended on an automatic control or an information-only control. The page asks for confirmation. Clearing deletes the attestation's comment, even one the member cannot see, with no undo, and the confirmation does not always mention the comment.